**Session cost at list rates and server tool usage in Managed Agents**

What a beta Claude Managed Agents session has cost over all of its turns, calculated at public list rates, can be read from the session usage snapshot (`BetaManagedAgentsSessionUsageSnapshot`). That cumulative amount has the type `BetaMonetaryAmount` and sits in the optional `list_cost` field. The same snapshot also accumulates, over every turn, the usage of tools that the server executed. Its optional field for that total is `server_tool_use`.